Commitments change when a product moves from "beta" to "GA" (general availability), and a country name in a ticket can signal jurisdictional expansion. Those are the reasons an agent in Anthropic's claude-for-legal repository gives for flagging such launch tickets to product counsel. Third-party vendor names missing from the approved list draw a flag as well. All three appear under the privacy triggers of the launch-watcher agent in the product-legal plugin.